The team-chat skill, part of the partner-built Zoom plugin in Anthropic's knowledge-work-plugins repository, includes an environment variable reference for Zoom Team Chat apps. That reference lists six standard `.env` keys, and for each one it gives whether the key is required, what it is used for and where to find its value. The six keys are:

```
ZOOM_CLIENT_ID
ZOOM_CLIENT_SECRET
ZOOM_REDIRECT_URI
ZOOM_BOT_JID
ZOOM_SECRET_TOKEN
ZOOM_VERIFICATION_TOKEN
```